**Q: So my Claude project got big, flipped into RAG mode, and now I'm clearing out a pile of old drafts. Is it stuck that way for good? I assumed I'd have to rebuild it as a new project.**

The switch isn't permanent. If your project knowledge later drops below the context window threshold, Claude can automatically convert the project back to context-based processing, where the project content is loaded into Claude's context rather than searched.

Retrieval augmented generation (RAG), available on the paid Pro, Max, Ultra, Team, and Enterprise plans, turns on when a project's content approaches or exceeds the context window limit. You can add and remove content at any time in a RAG-enabled project, and the mode follows the size of what remains.